**Q: Where does claude-for-legal's brief drafter learn my case theory and how my firm writes?**

From one configuration file. The brief-section-drafter skill, in the litigation-legal plugin of Anthropic's claude-for-legal repository, loads its context from this path:

```
~/.claude/plugins/config/claude-for-legal/litigation-legal/CLAUDE.md
```

The skill reads two things there. One is the case theory, which the draft has to stay consistent with. The other is house style, which the skill breaks into citation format, structure, tone and length norms. Loading this file is the first step that the skill lists for the `/brief-section-drafter` command.